The `templates/` directory in the Claude Code Migration Kit contains three named files, RULEBOOK.md, inventory.tsv and settings.json, together with an explanation of why each rule exists. In the kit's directory listing the entry reads:

```
templates/       RULEBOOK.md, inventory.tsv, settings.json (+ why each rule exists)
```

The settings.json template is the file a user copies to the target repo's `.claude/settings.json` before prompt 03.